**Q: Do I have to give Claude Tag a service account when I connect a Google Cloud identity? I was going to use the default compute one to save time.**

You don't have to supply one, but the default compute account won't be accepted. In Claude Tag's federated agent access, the **Service account to act as** field on a Google Cloud identity is optional. If you fill it in, it takes a service account in this form:

```
<name>@<project>.iam.gserviceaccount.com
```

Default compute service accounts and App Engine service accounts are both excluded. If you leave the field empty, Claude calls Google Cloud as the federated identity itself rather than acting as a service account.